**`Authentication failed` in Workload Identity Federation**

`Authentication failed` is the fixed message of the `401` `authentication_error` that `POST /v1/oauth/token` returns when Workload Identity Federation (WIF) on Claude Platform denies an assertion, the JWT issued by your identity provider. The response is opaque on purpose and reads the same whichever check failed. Anthropic writes the actual deny reason to the authentication history in the Claude Console, so a developer looks there and gains nothing from parsing the response body.